**`message-threads-2026-08-12` as a beta header**

`message-threads-2026-08-12` belongs to the class of values that Claude Platform calls beta headers, which open up experimental features and new model capabilities before they become part of the standard API. This particular one corresponds to message threads, the Messages API feature that holds a conversation on the server for a short time. It is the only beta header that message threads require, and it accompanies the `thread` parameter in the request.

```text
message-threads-2026-08-12
```